**Q: A teammate's code reads `tool_use_result` off a `UserMessage` in the Python Claude Agent SDK, but that field doesn't exist in my environment. Is it a typo, or am I missing something?**

It's a real field, and the likely cause is a version gap between your environments. Version 0.1.22 of the Python Claude Agent SDK added `tool_use_result` to `UserMessage`, one of the SDK's message types. Your teammate's code therefore depends on 0.1.22 or later.

Compare the installed `claude-agent-sdk` package versions on both machines. If yours is older than 0.1.22, upgrading gives `UserMessage` the `tool_use_result` field, spelled exactly as your teammate wrote it.